To learn about the meeting, the user or the participants, the frontend of a Zoom App needs no auth beyond calling `config()`. With that call made, SDK APIs like `getMeetingContext` supply the information:

```javascript
zoomSdk.config({...})
zoomSdk.getMeetingContext()
```

Here `zoomSdk` is imported from `@zoom/appssdk`, the bridge between the frontend and the Zoom client. The Zoom Apps architecture guide in the Zoom plugin (anthropics/knowledge-work-plugins) calls this way of getting data the contextual layer.